Wei writes most of her notes in Chinese and leaves her keyboard's input method on while editing configuration. When she listed tools that Claude Code should not use, the comma key produced the wide Chinese comma. Her habit was to switch input methods just to retype each separator.

That extra step is no longer needed for `disallowedTools`, the list that names tools to disallow. Claude Code 2.1.359 (January 5, 2027) added support for Chinese, Japanese and Arabic commas in `disallowedTools` lists. An entry typed like this is read as two tools, `Write` and `Edit`:

```text
Write，Edit
```

A teammate typing Japanese or Arabic punctuation gets the same support. The addition was made for `disallowedTools` lists, and Wei can check whether her installation is recent enough by running `claude --version`.